A cookbook publisher's lead agent works out two things with the editor: recipes use metric units, and a long list of house spellings applies. It then farms chapters out to copyediting helpers. How do those decisions reach them?

They don't travel by themselves. In a Claude Managed Agents (beta) multiagent session, each subagent runs in its own thread without the coordinator's conversation history. The coordinator has two ways to pass along what a subagent should act on. It can say it in the delegated message, which fits the short metric rule. Or it can write it to disk, since all threads share the filesystem, which fits the spelling list.

A line in the coordinator's `system` prompt can ask for both:

```text
When delegating, state the editor's rules in your message. Save long
lists to a file and tell the subagent where it is.
```